Priya has built an MCP server for her company's inventory system and has only ever called its tools from her own unit tests. She wants to list it in the Claude connector directory and wonders whether passing tests is enough preparation.

Before submitting an MCP connector to the directory, an author should exercise every tool the server exposes in two ways. The first is the MCP Inspector, described at https://modelcontextprotocol.io/docs/tools/inspector. The second is adding the server as a custom connector in Claude and using each tool there.

For Priya, that means going through the full tool list in both places, including the write tools she rarely touches. Directory criteria require every tool to return a successful response when called with valid parameters, and generic errors such as "Internal Server Error" with no detail fail review.